**Listing keys by who they act as, or keys that act as no one**

Some Claude API keys act as a user, some act as a service account, and some act as neither. Supplying user or service account IDs as strings selects keys in the first two groups, while supplying an empty value selects the third. The parameter that handles all of these cases is `principal_ids[]` on List API Keys (`GET /v1/organizations/api_keys`, beta). This request uses the empty value:

```bash
curl -G https://api.anthropic.com/v1/organizations/api_keys \
    -d 'principal_ids[]=' \
    -H 'anthropic-version: 2026-10-21' \
    -H "Authorization: Bearer $ANTHROPIC_API_KEY"
```